**Q: I'm new to Claude and type everything. Why would I talk to it instead?**

Anthropic's argument, from its July 23, 2026 voice mode announcement, is that "some problems you can't type your way through." The company presents voice mode, the spoken-conversation feature of the Claude apps, as a sounding board for that kind of problem. It names four situations: practicing for an important pitch meeting, deciding between multiple offers, reviewing your own process out loud, and brainstorming new ideas. The announcement's title, "Think through hard problems in voice mode," reflects the same framing.